# Architecture decision record: reaching Claude Platform on AWS over PrivateLink

**Context.** An application inside a VPC calls Claude Platform on AWS, the Anthropic-operated Claude API that is accessed through AWS. The workspace is in `us-east-2`. Its requests go to the same API endpoints as the first-party Claude API, with three differences: the base URL, the authentication method, and the `anthropic-workspace-id` header that names the workspace.

**Decision.** The VPC connects through AWS PrivateLink. The network team creates an interface VPC endpoint in `us-east-2`, because the endpoint belongs in the workspace's AWS region, and enables private DNS on it.

**Value to enter.** The endpoint service name follows the pattern `com.amazonaws.{region}.aws-external-anthropic`. For this workspace it is:

```text
com.amazonaws.us-east-2.aws-external-anthropic
```

**Value to leave alone.** The base URL hostname follows a different pattern, `aws-external-anthropic.{region}.api.aws`. For this workspace it is:

```text
aws-external-anthropic.us-east-2.api.aws
```

The two strings are not interchangeable. The first identifies the service when the endpoint is created, and the second is where requests are sent.

**Consequences.** Application code stays as it is. The hostname doubles as the service's private DNS name, so with private DNS enabled on the interface endpoint it resolves to that endpoint from inside the VPC. The SDK client and any cURL scripts keep their existing base URL. That resolution depends on the private DNS setting, so the setting is part of this decision and is checked when the endpoint is reviewed.